A client reading a streamed Messages API response can rely on the order of events to tell how far along Claude's reply is. As described in the July 2, 2024 Claude Cookbook guide on retrieval augmented generation, the opening of the stream is marked by `message_start`. The body is a series of content blocks, and every block has its own start, delta and stop events. Once the blocks finish, `message_delta` events follow. The event that closes the stream is `message_stop`. Events that may turn up at any point between the others are ping events.